**Q: I'm on a Mac, so I figured the link between Claude for Excel and Claude for PowerPoint launched for Windows users only. Was I left out?**

Mac users were included. When Anthropic published "Advancing Claude for Excel and PowerPoint," the improved communication between Claude for Excel and Claude for PowerPoint, in which conversation context is shared across open files, was available to all Mac and Windows users on paid plans. Two conditions applied: a paid plan was required, and the feature was in beta. Skills in Excel and PowerPoint, which turn workflows into one-click actions, were also available on all paid plans at announcement.